One codebase serves a hotel group's guest-messaging bot on the Claude API, Microsoft Foundry and Amazon Bedrock (`bedrock-runtime`). The team wants a single switch that stops long chats from being reprocessed in full on every message.

Automatic prompt caching is that switch on two of the three deployments. A single field at the top level of the Messages API request body enables it, and the system places the cache breakpoint, the point up to which the prompt is cached, on the last cacheable block:

```json
{ "cache_control": { "type": "ephemeral" } }
```

Every platform offers this except Amazon Bedrock (`bedrock-runtime`), which answers a top-level `cache_control` with a 400 error. The `bedrock-runtime` code path therefore needs explicit cache breakpoints: the same `cache_control` object is placed on individual content blocks, and the top-level field is left out.